Which models share a given rate limit depends partly on the organization, since the Claude API reports only the models that organization can access. For entries whose `group.type` is `"model_group"`, the beta endpoint `GET /v1/organizations/rate_limits` names those models, both by model name and by alias. For every other group type there is no list and the value is `null`, so parsing code should expect it. This information lives in each entry's `models` field.